A library-cataloging vendor files its change ticket under "AWS only": offer no-retention processing through Amazon Bedrock. The Anthropic organization chosen for the link also serves customers through several Claude Platform workspaces, and nobody has listed those as affected.

They can be. The Bedrock setup for zero data retention (ZDR) includes accepting the **Platform Zero Data Retention terms** in Anthropic's Verification Portal. If the chosen organization has Legacy ZDR and also serves end customers on Claude Platform, accepting turns on ZDR there too, in every workspace without 30-day retention.

ZDR on the models that the terms cover may be offered only to eligible business customers, and requests from the rest get standard retention. So the vendor checks whether the organization has Legacy ZDR and, if it does, separates the Claude Platform traffic before the admin accepts the terms.